Among its nine tools, the Flourish MCP Server, which the Claude marketplace lists as Flourish Financial for use by financial advisors, has three that search for users and two that deal with invitations. The search tools differ by the field they search on:

```
flourish_search_users_by_email
flourish_search_users_by_id
flourish_search_users_by_name
```

The invitation tools are these:

```
flourish_invite_user
flourish_get_pending_invitations
```